**A deeper pass before merging**

A substantial change that's about to merge can hide problems a local review misses. For that moment, Claude Code offers a deeper review in which multiple agents explore the change in the cloud and verify their findings. The feature is ultrareview, in research preview and available only with claude.ai authentication, not through Amazon Bedrock, Google Cloud's Agent Platform, or Microsoft Foundry. Start it from a git repository with `/code-review ultra`.